# Reference map: which input answers which question in growth-pulse

The growth-pulse skill in Anthropic's Small Business plugin has Claude build a growth brief (the pulse) from connectors or from files the owner supplies. Uploading files is a first-class mode, not a degraded one, because many owners in this segment have no clean connector on the growth side.

| Question | Connected source | What the owner can supply |
|---|---|---|
| Funnel conversion | HubSpot | CRM deal export |
| Channel and product performance | Processors and storefronts | Sales report for the month |
| Campaign return | TikTok Ads, Mailchimp | Campaign performance CSV from Ads Manager |
| Sentiment | Reviews, disputes, email, tickets | Pasted recent reviews |

HubSpot is the skill's spine. Without it, and without the deal CSV that gives the same views, funnel conversion is unavailable and the pulse leans on revenue trend.

Revenue systems each have a best use. QuickBooks gives realized revenue that ties to the books. Shopify gives order counts, SKU-level revenue and repeat purchase rate, while Square covers in-person and per-location revenue. Stripe and PayPal show settlement timing, fees, refunds and subscription revenue.

Mailchimp answers three email questions: campaign analytics supply opens, clicks and attributed revenue per campaign, e-commerce analytics supply the email-attributed slice of revenue, and audience-growth analytics supply subscribers added and lost.

Sentiment is included because, in the skill's account, it moves before revenue does. It draws on Google, Yelp and industry-site reviews via web research, PayPal and Stripe disputes and chargebacks, Gmail or Microsoft 365 complaints, cancellation requests and refund asks, and HubSpot tickets if support runs through the CRM.